Greta keeps the spreadsheet of third-party libraries for a company that makes scheduling software. One row lists the Go library that the engineers use to call Claude, and two people have filled in different licenses for it: one wrote MIT, the other Apache. She wants to record the terms accurately.

The library is the Anthropic SDK for Go, which provides access to the Claude API from Go applications. The project is licensed under the Apache License, Version 2.0. There is an exception that explains the disagreement: the project changed from the MIT License, and versions released before that change remain under the MIT License. Third-party contributions merged before the change also stay under MIT. Greta's entry should therefore name Apache 2.0 as the project's license, note both MIT exceptions, and record which SDK version the engineers use.